The Celayix plugin in the Claude marketplace provides eight tools for querying Celayix workforce management data from an LLM:

- `read_employees`
- `read_shifts`
- `read_customers`
- `read_sites`
- `read_services`
- `read_shift_log`
- `read_time_off_requests`
- `read_qualifications`

All eight names begin with `read_`. Two of them refer to shifts, namely `read_shifts` and `read_shift_log`.